`user.custom_tool_result` in Claude Managed Agents reports the outcome of a custom tool call through two fields. `custom_tool_use_id` takes the `id` of the `agent.custom_tool_use` event being answered, which ties the result to its call. `content` carries the output as an array of blocks, such as one text block of serialized JSON. In TypeScript, where `event` is the tool-use event:

```ts
{
  type: 'user.custom_tool_result',
  custom_tool_use_id: event.id,
  content: [{ type: 'text', text: JSON.stringify(result) }],
}
```